**MCP Server Cards omit tools, resources and prompts**

MCP Server Cards, the static documents that describe remote Model Context Protocol (MCP) servers under SEP-2127 (Final, created 2026-01-21), intentionally contain no primitive definitions, meaning no tools, resources or prompts. The primitives a server exposes can vary by authenticated user, session, configuration, feature flags and deployment state, and a static document cannot represent that reliably. There is currently no viable substitute for listing them at runtime with `tools/list`, `resources/list` and `prompts/list` under the logged-in user's identity.